**Where did the Slack example for Claude Managed Agents go? It isn't in the cookbooks repo anymore.**

The Slack × Claude Managed Agents example now lives in the Claude Quickstarts repository, `anthropics/claude-quickstarts`, under `managed-agents/slack`. It used to sit in the `anthropics/claude-cookbooks` repository, in the `managed_agents/slack` directory, where a README now points to the new home. Note the spelling difference: the old path uses an underscore and the new one uses a hyphen. The address is:

```
https://github.com/anthropics/claude-quickstarts/tree/main/managed-agents/slack
```

For background, Claude Managed Agents is Anthropic's hosted runtime for stateful, tool-using agents, in which an agent and a sandboxed environment are defined once and then run in sessions.